Keeping Claude Code traffic apart from an organization's other Claude API workloads does not require an administrator to create a workspace by hand. As soon as the first member signs in to Claude Code using their Claude Console account, Anthropic adds a dedicated workspace to the organization. The API keys, usage and rate limits that belong to Claude Code are isolated there. On Claude Platform this automatically created workspace is called the Claude Code workspace.